`updated_at.gte` and `updated_at.gt` are filters on the remote session list of the Compliance API. Combined with `order_by=updated_at`, either one narrows the list to the sessions that have had activity since a given time. That makes the pair suitable for polling for sessions with new activity. The Compliance API added this ability on December 3, 2026.